**Claude Mythos 5.2 is newer than Mythos 5, so surely it picked up data residency on Claude Platform on AWS?**

It didn't. Data residency on Claude Platform on AWS doesn't include Claude Mythos 5.2, Mythos 5.1 or Mythos 5, for either the Messages API or Managed Agents.

These three models support data residency, the ability to choose where inference runs with `inference_geo` (`"us"` or `"global"`), on two other platforms. On the first-party Claude API, they're covered in both the Messages API and Managed Agents. On Claude Models on Google Cloud (Anthropic managed), they're covered in the Messages API.

If you're staying on Claude Platform on AWS and want the geo setting, supported models there include Claude Fable 5.2, Claude Opus 5.6, Claude Sonnet 5.6 and Claude Haiku 5.5.